**Six budget lookups requested at once**

Six employees needed a budget check, and `claude-sonnet-4-6` asked for all six lookups in the same reply instead of spreading them over six replies. That Claude API message opened with a short text block and continued with six calls to the mock tool `get_custom_budget`, giving seven content blocks in total. The example comes from the regular tool calling run in the Claude Cookbook's Python tutorial on Programmatic Tool Calling (November 24, 2025). It shows that Claude can place multiple tool use blocks in one assistant message.